**The analyze step: when to spawn an analyzer subagent**

The analyze step opens each round of hill-climbing a Claude-powered app against a fixed eval. Normally it spawns one fresh analyzer subagent, using the Claude Code Task tool, to propose the next change. The analyzer can be skipped when the next change is already clear, either because the app's owner named a specific fix or because the last round's result points straight at one. In that case `vN/change.md`, the round's description of its change, is written directly.